**An unfamiliar string in a code review**

While reviewing a pull request for a veterinary clinic scheduling product, a new hire finds `user-profiles-billing-2026-10-01` attached to some Claude API requests and asks whether it can be deleted as clutter.

It is a beta header. On the Claude API, beta headers give access to experimental features and new model capabilities before they become part of the standard API. This one belongs to Linked billing, the Claude Platform OAuth feature that lets clinics pay for their Claude usage in the product through their own Claude organizations.

The reviewer should check each request for the `billing_policy` field, which marks who pays. Requests that send the field need the header, so it stays on those. Requests without the field don't need it. Linked billing is still in beta, so its endpoints, parameters and behavior can change.